**Two null results in cache diagnostics**

`diagnostics: null` and `{"cache_miss_reason": null}` look alike but mean different things in cache diagnostics, the opt-in server-side request comparison for Claude API prompt caching, on platforms that have it.

- `diagnostics: null` says that nothing diverged before the last cache breakpoint. It does not say that the cache hit.
- `{"cache_miss_reason": null}` says that the comparison wasn't ready, so look again on the next turn.

To confirm an actual hit, read `cache_read_input_tokens` in the response's `usage` object.